Two plugins at a ski resort go through the same upload job, yet they behave differently. Changes to the lift-status plugin reach staff right away, while changes to the rental-desk plugin never appear.

The difference is the pin. In the Plugins API for Claude Enterprise organizations, a pinned plugin is held to a chosen version, and the plugin object shows this in `served_version_pinned`. After `POST /v1/organizations/plugins/{plugin_id}/versions`, there are two outcomes:

- **Pinned:** the upload is stored, and members are not served it until someone chooses it, for example by setting `served_version_id` with `POST /v1/organizations/plugins/{plugin_id}`.
- **Not pinned:** members normally get the upload as soon as it is stored. When content scanning is on, this can leave members without the plugin.

The rental-desk build needs to be promoted. Pinning the lift-status plugin would stop its automatic serving too, and a pin cannot be undone through the API or in claude.ai.